**Changing Claude's voice in Claude Code without changing how it codes**

An author of a custom output style has to decide whether Claude will still be working as a software engineer. A style that turns Claude into a writing assistant has no use for Claude Code's software engineering instructions, and no setting is needed in that case. A style that only alters communication, such as leading explanations with a diagram, should retain them so that Claude's coding stays the same. The frontmatter line that retains them is:

```markdown
---
keep-coding-instructions: true
---
```